"The quote doesn't match the answer," an editor at an online cheese-making course reports. A student asked only about aging temperature. The reply was one short sentence in fresh wording, yet the evidence panel showed a whole paragraph that also covered humidity and turning.

Nothing is broken. The lesson was sent to `claude-opus-5-6` through the Messages API as a `search_result` block with citations enabled, and the paragraph was a single text block. The answer text is free to rephrase or to use just one detail. The citation's `cited_text` field reproduces each cited block in full, because Claude cites whole text blocks and cannot point at a substring inside one.

The app should therefore present `cited_text` as the supporting passage and should not expect it to equal the sentence above it. For a tighter passage, the lesson's `content` array can be split into smaller text blocks.